Converting an old test command is the last step before a pet-adoption site's developer can try Claude on animal bios with a plain secret. The cURL command was first written to sign its request with AWS credentials, and she has simply appended a header carrying her new key.

For Claude in Amazon Bedrock, adding the header is only half of the change. A direct HTTP request to the `bedrock-mantle` endpoint that uses a bearer token (an Amazon Bedrock API key, in AWS terms) sends the token instead of a signature, so the signing parts come out. Examples of what to delete:

```
--aws-sigv4
-u
x-amz-security-token
```

The first two are cURL options and the third is a header. What stays for authentication is the token itself, sent either in `x-api-key` or as `Authorization: Bearer <token>`.